The Phase 4 validation checklist of the pitch-deck skill in anthropics/financial-services is applied to an image of each slide. It asks whether text is readable against the background, whether tables are actual objects with no `|` or tab separators creating fake columns, and whether charts and tables fill their designated areas. It also checks for consistent bullet formatting within sections, matching font sizes across same-level boxes, no content beyond slide boundaries, and no retained placeholder formatting, meaning large colored boxes with data dumped in. The last item is cross-slide consistency: a metric must be identical on every slide where it appears.